Deal Link is the last column of the deals table on the slide built by the S&P Global funding-digest skill. Each cell contains clickable "View →" text that points to the deal's Capital IQ profile at this URL:

```
https://www.capitaliq.spglobal.com/web/client?#offering/capitalOfferingProfile?id=<transaction_id>
```

The placeholder `<transaction_id>` is replaced with the `transaction_id` value that the `get_rounds_of_funding_from_identifiers` tool returns for that funding round.